PyMongo, installed under the package name `pymongo`, is a Python toolkit for MongoDB that enables interactions with a MongoDB database. It is one of the five libraries set up in Step 1 of the Claude Cookbook tutorial "How to build a RAG system using Claude and MongoDB" (March 6, 2024), where Claude models answer from context retrieved out of the database.

```python
%pip install pymongo datasets pandas anthropic voyageai
```